**Q: I opened my Pages Router signature endpoint with a GET and got a 405. I copied it from the Zoom plugin, so I thought GET would work. Is the sample broken?**

The sample is behaving as written: it accepts only POST. In the Next.js Pages Router example from the Zoom plugin, a partner-built Claude plugin in Anthropic's knowledge-work-plugins repository, the Zoom Video SDK signature endpoint is `pages/api/signature.ts`. Its handler is typed with `NextApiRequest` and `NextApiResponse`, and it begins by rejecting other methods:

```typescript
if (req.method !== 'POST') {
  return res.status(405).json({ error: 'Method not allowed' });
}

const { topic, role } = req.body;
```

For a POST, it reads `topic` and `role` from `req.body`, signs the JWT, and replies with status 200:

```typescript
res.status(200).json({ signature });
```